**`run_in_background: true` for eval runs in `/claude-api hillclimb`**

In the `/claude-api hillclimb` loop, which improves a Claude-powered app by repeatedly changing it and re-running a fixed eval, the `Bash` option `run_in_background: true` is how the eval runner gets launched in an interactive session. The launch is one `Bash` call, and the job it starts is the eval command itself, with no `Agent` or subagent wrapped around it. A completion notification arrives when the command exits. Because a run can take minutes to hours, this leaves the conversation open for the user's questions.